An audit of old integrations at a textile exporter turns up a Claude credential with no person or service account attached. It still drives a fabric-description writer, and a developer about to build a second tool wonders whether to create another like it.

That credential is a workspace key, the legacy type of Developer API key on Claude Platform, made when **Linked account** is set to **Not linked**. It acts as no one. Its reach is the workspace where it was created, and archiving that workspace makes it stop working.

The second tool should use a newer type: a personal key if only the developer runs it, or a service account key if it's shared or unattended. Each is tied to an identity and doesn't outlive its owner. For the existing writer, Claude Platform's Replace a workspace key instructions cover moving off the legacy key.